**What a client does after a successful Zoom API request**

Successful Zoom REST API responses do not all carry the same thing. An UPDATE or DELETE operation commonly succeeds with no body at all, and that outcome is signalled by `204 No Content`. When a request creates a resource, the new resource's URL is found in the `Location` header, and the status is `201 Created`. When the request simply succeeds and there is a body to parse, the status is `200 OK`. This guidance comes from the common-errors reference in the Zoom plugin, a partner-built plugin in Anthropic's knowledge-work-plugins repository.